**`time_bucket_width=1d` with `limit=1000`: the legacy daily report**

`time_bucket_width=1d`, the same `group_by[]` as before, and `limit=1000` for paging together reproduce the legacy Usage and Cost API's daily report on Claude's beta Usage and Cost Analytics API. In the Anthropic Python SDK:

```python
client = anthropic.Anthropic()

rows = client.beta.organization.analytics.usage.list(
    starting_at="2026-09-01T00:00:00Z",
    ending_at="2026-09-08T00:00:00Z",
    time_bucket_width="1d",
    group_by=["model"],
    limit=1000,
)

for row in rows:
    print(f"{row.starting_at} {row.group.model}: {row.usage.total_tokens}")
```

Adding `order_by=time&order=asc` to the request, which this sample omits, puts the days in order. Afterward, group rows by `starting_at` and insert zeros for missing days, but skip recent days, whose data might not have arrived.